**Q: I'm new to MCP events. Can a GitHub server's push event automatically call a tool on my Slack server, or fill in a prompt template when it fires?**

The protocol does neither of these for you. SEP-3415, the Model Context Protocol (MCP) Events Extension (created 2026-10-05, status Final), has no cross-server event routing, meaning no mechanism for one server's events to trigger another server's tools. It treats that as an application and orchestration concern, so the connection between the GitHub event and the Slack tool lives in your application.

Prompt templates designed to be instantiated when a specific event fires are called event-bound prompts. They are not in scope for this revision and are deferred to a future version.